# Lecture notes: key reach and organization settings in Claude Compliance API deletes

Whether a correctly scoped key can delete a project in the new projects experience turns on two further questions: which organizations the key may delete in, and what the compliance settings of those organizations allow.

**Reach.** A Compliance Access Key created in claude.ai after June 2026 deletes these projects only in the organization where it was created. Keys created at admin.claude.com reach any organization under the parent organization, and so do most, though not all, older keys that work across all organizations. When a key confined to its own organization targets a project held elsewhere, the result can be a 403 without an error code, whose message opens with `Your API key can delete this kind of`. Resend it with a key that covers only the project's organization.

**Settings.** Wide reach is no guarantee, because an organization's compliance settings can still block the request. Two calls are exposed to this:

- `DELETE /v1/compliance/apps/projects/{project_id}` on a project in the new projects experience
- `DELETE /v1/compliance/apps/chats/files/{claude_file_id}` on one of that project's files

Such a refusal is a 403 of type `permission_error`, and the value in `error.details.error_code` determines the response.

| Error code | Next step |
| --- | --- |
| `organization_requires_own_api_key` | Send the request again with a Compliance Access Key that covers only the project's organization. |
| `organization_compliance_restricted` | Stop retrying. Contact your Anthropic representative if the content has to be deleted. |

The first code and the no-code 403 both lead to a key limited to the project's organization. The second code offers no fix through a different key.